**Q: Our per-person usage report from the Claude for Government Analytics API includes people who have left. Can I drop them without changing the totals?**

You can drop them, but the totals will change. Setting `exclude_deleted_users` to `true` leaves out the usage of members who are now deactivated or in another organization. Their usage is removed from the results, so totals drop.

The parameter requires `group_by[]=actor`, which splits the rows by member:

```text
starting_at=2026-10-01T00:00:00Z&group_by[]=actor&exclude_deleted_users=true
```

It is accepted on both the `/usage` and `/cost` paths of the Analytics API, which is in beta. If you need a total that still includes former members' usage, leave the parameter out of that request.